**Auditing a Claude Haiku 5.5 agent bill. Sort by request count or by prompt size?**

Sort by prompt size, and look first at anything over 100,000 tokens. On Claude Haiku 5.5, prompts past that length pay long context prices, which are higher, so a handful of them can outweigh everything else.

Anthropic's 79-task test on Claude Managed Agents shows how lopsided this gets. About 5% of Claude Haiku 5.5's requests had prompts over 100,000 tokens, and that slice carried 73% of its cost. The effect reached the headline result too: token prices fell by up to 90% from Claude Haiku 4.5 to Claude Haiku 5.5, while the token cost of the 79 tasks fell by about 75%.